Anthropic's Enterprise AI Transformation Guide for Life Sciences defines two of its five pilot metric dimensions as scientific and regulatory impact and satisfaction. Impact metrics track outcomes such as faster discovery timelines, improved trial recruitment and retention, earlier safety-signal detection and higher-quality submissions. Satisfaction scores capture the user experience through Net Promoter Scores, task difficulty ratings and willingness to recommend the tool.